**Is there a way to summarize old turns without Claude Sonnet 5.6 losing the reasoning from the last few?**

Yes: have the Claude API produce the summary through on-demand compaction. Claude Sonnet 5.6 is one of the models with preserved thinking, where a change to the system prompt, the tools, or an earlier message can invalidate the thinking that follows it, so the request fails the prefix check and can return a 400 error. On-demand compaction is the route that lets recent turns stay in the conversation together with their thinking, provided you meet its conditions for kept thinking.

The API returns a compaction block. Place that block at the very start of `messages`, take out the messages it summarizes, and let the recent turns follow it.